# State Table: What a C# Client Knows About a Custom Tool Call

In Claude Managed Agents (beta), a custom tool runs in the client's code. The agent emits a `BetaManagedAgentsAgentCustomToolUseEvent`, and the client replies with a `BetaManagedAgentsUserCustomToolResultEventParams`. After a reconnect, the session history alone cannot separate a call that never started from one that ran and whose result failed to send, since both appear to be waiting.

The client supplies the missing knowledge with two writes to storage that outlives it: the call's ID before the tool starts, and the output before the result is sent. Build this record first and add reconnects afterward.

| History shows | Storage holds | Action |
|---|---|---|
| Waiting | Nothing | Answer the call as usual, according to its permission |
| Waiting | ID and output | Resend the output without running the tool |
| Waiting | ID only | Send an error result without running the tool |
| Has a result | Anything | Leave it alone |

"Waiting" is determined from the full event history. Events without a `ProcessedAt` are ignored in that determination, and they are not marked as handled.

The third row sends a result like this one:

```csharp
await client.Beta.Sessions.Events.Send(session.ID, new()
{
    Events =
    [
        new BetaManagedAgentsUserCustomToolResultEventParams
        {
            CustomToolUseID = call.ID,
            Content = [new BetaManagedAgentsTextBlock { Text = $"{call.Name}: the outcome is unknown." }],
            IsError = true,
        },
    ],
});
```

A related change applies to tools that take a long time. When the event loop awaits every tool run and approval inline, calls are answered one by one. Running the slow ones as separate tasks lets the loop go on reading the stream, and the same two storage writes belong inside each tool run wherever it executes.